**Reviewing a pull request that changes our Claude warm-up call from `max_tokens=1` to `max_tokens=0`. Doesn't the model have to emit something for the cache to be written?**

It doesn't. With `max_tokens: 0`, the Claude API reads the prompt, writes the prompt cache at any `cache_control` breakpoint and returns at once. The one-token version is a workaround that some applications use, and zero is preferable for three reasons: there is no single-token reply to discard, no output tokens are billed, and the request's intent is unambiguous. A cache write is still charged if the prefix isn't already cached.

Check that the request allows zero. It is rejected with `stream: true`, extended thinking (`thinking.type: "enabled"`), `output_config.format`, a `tool_choice` of type `any` or `tool`, and inside Message Batches.